**Q: I've heard the mid-investigation updates from claude-tag-oncall are deliberately tiny, like two sentences and a couple of leads. True?**

That's accurate. An interim update from the `incident-investigate` skill has a bold `**TL;DR:**` header over at most two short sentences, followed by the one or two leads Claude is working, with three as the upper limit. Visuals are kept out of that text: when a chart or flow chart explains the cause or provides evidence for it, Claude renders it to an image and posts it as its own message. The full ranked report and its tables are held back for the final post of the investigation.